A year of the Claude Team plan, credits for the API, special offers on tools for running an AI-native company, and office hours with Anthropic's Applied AI team are among the benefits that Anthropic listed on October 6, 2026 for members of one program. That program is Claude Startups, which Anthropic runs for founders who build their companies on Claude.